"I think I ruined the whole sweater at the armhole," writes a customer of a knitting-pattern shop. The shop's help assistant, running on Claude Sonnet 5, replies with a correct list of steps and no word about her worry. The owner wants answers that sound like a friend at the next chair.

A warmer or more conversational product voice is something to ask Claude Sonnet 5 for in the prompt. Two sentences serve the purpose:

```text
Use a warm, collaborative tone. Acknowledge the user's framing before answering.
```

The first sets the tone, and the second asks the model to recognize how the customer described the problem before it moves to the fix. Sampling parameters are no route to a different voice here: setting `temperature`, `top_p`, or `top_k` returns a 400 error on Claude Sonnet 5, so system-prompt instructions do this work.